**I'm fixing my Claude Code setup for Claude Models on Google Cloud (Anthropic managed). I edited an environment variable with the session still open, and it behaves the same as before. Shouldn't it notice right away?**

Restart Claude Code first. That step follows any variable change you make while troubleshooting this provider, whether you set `CLAUDE_CODE_USE_ANTHROPIC_GOOGLE_CLOUD` to `1` or removed something like `CLAUDE_CODE_USE_BEDROCK`.

Once it's running again, type `/status` at the Claude Code prompt and check that the change appears. For instance, the `API provider` line should contain `on Google Cloud`, the `GCP project` line should name your project, and the `Workspace ID` line should show your workspace ID. If `/status` doesn't reflect the change even after a restart, see Claude Code's troubleshooting entry "A value you set is ignored."